# Product spec: progress messages in a chat interface for Claude Fable 5.2

**Goal.** An analyst watches a Claude Fable 5.2 agent work through long turns of tool calls and should be able to follow along.

**Options considered.** Claude Fable 5.2 can be made more communicative in three ways: a reminder that the harness (our request loop) appends as a turn-scoped system message, system prompt text requesting an opening line and closing recap, or a single system prompt sentence requesting periodic updates. The single sentence is the fallback for harnesses that can't add the reminder and for platforms without mid-conversation system messages. Ours has neither limit, so we combine the first two.

**Requirement 1: system prompt text.** A person is directly in the loop, which is the setting this text is meant for:

```text
Before you start, say in a line what you're about to do; brief updates while you work help the user follow along. Close with a short recap that stands on its own (what you found, what you did, and what's next), so a reader who only sees the last message has the full picture.
```

In Anthropic's coding tasks, every run with this text began with a message before the first tool call.

**Requirement 2: reminder.** After several silent steps, the harness sends "The user hasn't heard from you in a while: say in a few words what you're doing, then continue." with `clear_at: "next_user_message"` (beta, header `mid-conversation-system-clear-at-2026-08-21`).

**Requirement 3: history.** Sent reminders remain in `messages`, unchanged, on all later requests. Stripping or rewording one alters an earlier turn and invalidates the thinking blocks that follow.

**Cost expectation.** Anthropic's coding tests measured roughly 20 percent more output tokens per task for the system prompt text. The reminder roughly halved the longest silence with no noticeable token or time increase.